**Self-test: iterating Admin API members in five SDKs**

These exercises cover the Claude Admin API, which manages an organization and appears under the beta organization accessor in SDK releases from August 26, 2026 on. Auto-paging means that the SDK fetches further pages during iteration.

**1.** An organization has 25 members. How many times does a Python loop over `client.beta.organization.users.list(limit=10)` run?
*Answer:* 25 times. `limit` sets the page size, and the iterator fetches the remaining pages on its own.

**2.** Which TypeScript construct walks through every member?
*Answer:* `for await`, applied to `client.beta.organization.users.list({ limit: 10 })`, auto-pages through all results.

**3.** A TypeScript developer types `client.beta.organization.api_keys`. What is the correct spelling?
*Answer:* `apiKeys`. TypeScript uses camelCase for these sub-resources, and so also has `rateLimits`, `serviceAccounts` and `externalKeys`.

**4.** In C#, `page` holds the result of `client.Beta.Organization.Users.List(new() { Limit = 10 })`. Which loop reaches all members?
*Answer:* `await foreach (var u in page.Paginate())`.

**5.** What is missing from this Go code?

```go
users := client.Beta.Organization.Users.ListAutoPaging(ctx, anthropic.BetaOrganizationUserListParams{Limit: anthropic.Int(10)})
for users.Next() {
	user := users.Current() // ...
}
```

*Answer:* The error check that follows the loop: `if err := users.Err(); err != nil { /* handle */ }`.

**6.** Which call turns Java's `client.beta().organization().users().list(params)` into something that a for-each loop can follow across pages?
*Answer:* `.autoPager()`:

```java
for (var user : client.beta().organization().users().list(params).autoPager()) { /* ... */ }
```